Adobe for Claude, the Adobe plugin in the Claude marketplace, works from a description: the user says what they want to make or change. According to its listing, Adobe can then help turn ideas, images, videos, and documents into polished outputs. The listing gives four examples of this work, which are editing multiple photos, creating assets, editing and organizing PDFs, and resizing video.